Fast mode in Claude Code is most cost-efficient when you enable it at the start of a session. The configuration makes supported Opus and Fable models faster at a higher cost per token, and the first time you turn it on in a conversation, the conversation so far is billed as a cache write at fast mode pricing. That charge is smallest at the start, so switching on with `/fast` mid-conversation costs more.